Teams that want everyone to see what an AI agent does can place it where work already gets reviewed, which lets reviewers change either the instructions or the output. They can mark its work clearly, so nobody mistakes it for a human colleague's. They can also let reviewers coach it: Asana's agents post their plan and steps in the shared task, where others add instructions or feedback. These three practices come from Anthropic's September 29, 2026 article on Asana's human-agent teams, titled "Agents you can coach: how Asana builds human-agent teams with Claude."